Taking a seat tier away from an organization that is using it in Claude for government takes preparation before the allocation goes to 0. The tenant administrator starts by allocating enough seats on a different tier. Next, the administrator asks the organization's owners to shift everything to that tier: anyone remaining on the old one, their group mappings, and the mark labeled **New members start here**.